Anthropic's guide "The AI investment firm" names four things a firm needs so that Claude can apply its senior people's methods widely. They are connected data, methods written as skills (sets of instructions Claude follows), evals that score the agent's work, and a memory of past work. The guide says that all four belong to the firm, that teams refine them as they work, and that each new model starts from everything the firm has built.